**Q: A colleague told me that the Zoho Projects plugin lets Claude trash a project and also restore one. Did I hear that correctly?**

Yes. The Zoho Projects plugin for Claude has both a trashProject tool and a restoreProject tool. They are two of the six MCP tools (named operations that Claude can call) that the plugin provides for projects:

- getAllProjects
- getProjectDetails
- createProject
- updateProject
- trashProject
- restoreProject

Projects are the only kind of object with trash and restore tools in the plugin's Claude marketplace listing. Task lists, tasks and phases have get, create and update tools, while portals have only two get tools, getAllPortals and getPortalDetails.